Copying a colleague's Python sweep script, Tomás wonders whether every model should get the same reasoning setting. On the Claude API the setting is `effort`, and models differ: the Claude Cookbook cost optimization guide (published August 9, 2026) says Opus and Sonnet accept low through max, while Haiku 4.5 takes no effort parameter at all. Its ladder therefore lists label, model and effort like this:

```python
[
    ("opus · effort=high", OPUS, "high"),
    ("opus · effort=medium", OPUS, "medium"),
    ("opus · effort=low", OPUS, "low"),
    ("sonnet · effort=high", SONNET, "high"),
    ("sonnet · effort=medium", SONNET, "medium"),
    ("sonnet · effort=low", SONNET, "low"),
    ("haiku", HAIKU, None),
]
```

`OPUS`, `SONNET` and `HAIKU` are the notebook's own model constants. The Opus and Sonnet rungs state their effort explicitly because defaults differ by model, and the Haiku rung passes `None`. The guide leaves out `xhigh` and `max` for simplicity.